A release manager wants to add a Claude-driven step to the release process and asks whether it can sit in the same place as the upload to PyPI, the Python package index. In the anthropics/claude-agent-sdk-python repository, CLAUDE.md keeps the two apart.

The `publish` and `release` jobs in `build-and-publish.yml` hold the publishing credentials, which are the PyPI upload rights and the deploy key. Neither job calls Claude. The upload rights come from trusted publishing, and PyPI grants them only to jobs in the `production` environment. For that reason CLAUDE.md says to keep jobs that call Claude out of that environment.

The release manager's step therefore goes in a separate job outside `production`, and `publish` and `release` remain jobs that hold credentials and never call Claude.